**Q: Claude in Chrome just finished my Amplitude and Mixpanel summary, and now I realize it should have revenue in it too. I guess I have to rerun the whole thing with Stripe added?**

There's no need to start over. Claude in Chrome can look in a new tab, pull from another data source and add the results to the summary it already made. Continue the conversation with something like:

```text
Can you also pull our revenue metrics from Stripe? I need MRR, new subscriptions this week, and churn rate. Add them to the summary.
```

Because Claude works through your existing browser sessions, log into the additional tool in Chrome as you did for the analytics dashboards.